**A pairing session on keeping a Linked billing customer's token fresh**

*A new engineer and a teammate look at the token service for Linked billing, part of the Claude Platform OAuth beta, which can change and might not suit production use.*

**New engineer:** Why does this job run so often?

**Teammate:** A customer's OAuth access token lasts 1 hour at most. Before it expires, we trade the refresh token for a new pair.

**New engineer:** So the link lives forever if the job keeps running?

**Teammate:** No. A refresh token lasts at most 1 year from the code exchange, and refreshes add no time. We link the customer again before then.

**New engineer:** Why raw HTTP and not the Python SDK client?

**Teammate:** No SDK covers `auth.claude.com`. We use `httpx2`, which comes with the Anthropic SDK. This is the bare call, without failure handling:

```python
response = httpx2.post(
    "https://auth.claude.com/v1/oauth/token",
    json={
        "grant_type": "refresh_token",
        "refresh_token": refresh_token,
        "client_id": client_id,
        "client_assertion_type": "urn:ietf:params:oauth:client-assertion-type:jwt-bearer",
        "client_assertion": client_assertion,
    },
    timeout=10,
)
```

The assertion is a JWT from our identity provider for the app's Expected audience, configured as the app's client authentication.

**New engineer:** I'd add automatic retries.

**Teammate:** Keep them off, both here and in any proxy. A refresh token resent more than 30 seconds after its first use ends the customer's connection. That's also why only this service refreshes, one refresh per customer at a time, and why replicas hold a shared lock from reading the stored tokens until the new ones are written.

**New engineer:** What happens first when the response arrives?

**Teammate:** We store the new refresh token. Only then does anything use the new access token.